Use linked cloud accounts when your organization reaches Claude through AWS, Google Cloud, or Microsoft Azure and wants an Anthropic program to apply there. Linking proves to Anthropic that you administer the AWS account, Google Cloud project, or Azure subscription. Two situations are linked another way. One is when your own customers use Claude through your product on Claude in Microsoft Foundry. The other is getting Enterprise Frontier Safeguards (EFS) or zero data retention (ZDR) on Amazon Bedrock.